**Delete Code Artifact: 404 for missing or foreign Artifacts**

Delete Code Artifact, the Claude Compliance API endpoint `DELETE /v1/compliance/apps/code/artifacts/{artifact_id}`, returns 404 when the requested Code Artifact doesn't exist. It returns the same 404 when the Artifact belongs to another parent organization. One exception applies: when the server cannot delete in every organization that the API key reaches, the response is a 403 with error code `deletion_not_allowed` in place of the 404.